To stop crashes, the developer of a PHP travel-itinerary planner wrapped the line that prints Claude's reply in a try/catch. Travellers now sometimes see an empty page where their plan should be.

The cause is the shape of a response in the Anthropic PHP SDK. `$message->content` is an array of blocks that may be `TextBlock`, `ToolUseBlock` or `ThinkingBlock`, and reading `->text` from the first one throws if it isn't a `TextBlock`. The safe pattern guards on the block type and prints every text block:

```php
foreach ($message->content as $block) {
    if ($block->type === 'text') {
        echo $block->text;
    }
}
```

Where the planner wants only the first text block, a `break;` after the echo ends the loop there:

```php
foreach ($message->content as $block) {
    if ($block->type === 'text') {
        echo $block->text;
        break;
    }
}
```